The Informatica plugin for Claude searches across the enterprise catalog in Informatica Intelligent Data Management Cloud. According to its Claude marketplace listing, it finds five kinds of items: tables, columns, files, glossary terms and policies. That range covers data assets (tables, columns and files) as well as the business glossary terms and the policies recorded in the catalog.